**If I export a chat from the Claude Science app, do the plots and data files come along with it?**

They don't. A chat export from the standalone Claude Science app is a JSON file of the chat, with no files included, so you need to download figures, reports, and uploads separately.

To export, open the chat's menu, choose **Export session**, then select **Download**. Each export covers one chat, so repeat it for every chat you want to keep. This requires access to the standalone app, which ended on December 16, 2026 (January 8, 2027 for Enterprise). Exporting is optional if your goal is moving to Claude, since work added at claude.ai/move-claude-science doesn't need to be downloaded first.